A subtitle-cleanup tool fixes punctuation line by line. On Opus 4.7 its requests carried no reasoning settings and got none. The developer upgrades to Claude Opus 5, wants the same no-reasoning behavior, and also plans to turn effort up to the top.

Claude Opus 5 changes the Claude API default. Thinking, the model's reasoning before its answer, is on unless disabled: omitting `thinking` runs adaptive thinking, the same as sending `{"type": "adaptive"}`. On Opus 4.8 and 4.7, omitting it meant no thinking.

Turning it off on Claude Opus 5 takes an explicit `{"type": "disabled"}`, which is accepted only at effort `high` or lower. Combined with `xhigh` or `max`, it returns a 400, so the developer must choose. These Python SDK arguments to `client.messages.create()` are accepted on Claude Opus 5:

```python
thinking={"type": "disabled"},
output_config={"effort": "high"},
```